Sending the header `context-1m-2025-08-07` no longer extended the context window of Claude Sonnet 4.5 or Claude Sonnet 4 once April 30, 2026 arrived. The beta behind it had been retired for those models, so anything over the standard 200k tokens produced an error on the Claude API. Developers who still needed a million tokens of context could get it at standard pricing, with no beta header at all, by migrating to Claude Sonnet 4.6 or Claude Opus 4.6.